# The Help improve our AI models setting and Cowork

**Help improve our AI models** is a setting in Claude found under **Settings > Privacy**. On Pro, Max, and Ultra plans, it determines whether your conversations are used to improve Claude, and Cowork conversations follow it. To review or change your choice, open **Settings > Privacy** at claude.ai/settings/data-privacy-controls.